**Tracing one prompt through two Claude Platform workspaces**

Following the same prompt through two differently configured workspaces shows who can reach the data at each stage.

**Workspace A: Anthropic-managed storage, Anthropic Human Review on.** Anthropic's automated safety monitoring systems check the prompt and the response for misuse. The step is entirely machine-run: no person reads the content, and no `anthropic_access` event (the record of someone at Anthropic viewing your data) is written. If monitoring finds something, a small, specialized team of approved Anthropic reviewers can look at it, and that team is the only one that does. Each viewing yields an `anthropic_access` event wherever Access Transparency, the feature that records such views, covers the access.

**Workspace B: Enterprise Frontier Safeguards (EFS) with customer-owned storage.** The automated misuse check still runs, again with no person involved and no event. The difference lies in where the data sits: Anthropic's systems place the organization's Sealed Safety Data in the organization's own bucket and retrieve it from there to perform the monitoring. The human stage differs as well. Anthropic Human Review is permanently off in EFS workspaces, and Anthropic's reviewers have access only while it is on. A Safety Case goes to the organization's own team for review instead.

**A third configuration.** Workspaces on Legacy Zero Data Retention (ZDR) follow neither path at the first stage, because automated safety monitoring doesn't run on them.